**Latency target for a Claude connector's OAuth endpoints**

OAuth endpoint latency is the time a remote MCP server's discovery, registration, and token endpoints take to answer Claude. The hard limits are 10 seconds for those endpoints and 30 seconds for refresh token requests, but developers should aim far below them. Staying barely inside the window isn't sufficient: a token endpoint that needs several seconds per response causes intermittent connection failures for users.